**`access_denied` and `issuer_in_use` at the setup endpoint**

`access_denied` and `issuer_in_use` are the `error` values a connector's setup endpoint uses to refuse an express admin setup request for Enterprise Managed Auth, Claude's auto-connect feature on Team and Enterprise plans. `access_denied` means the user doesn't administer the workspace, which is the customer's tenant in the connector's product. `issuer_in_use` means another customer's workspace has already registered the issuer. A refusal leaves all settings unchanged and comes back with a `4xx` status, `error`, and `error_description`, which Claude displays to the administrator.